**My week is mostly meetings with several colleagues, and lining everyone up takes forever. Am I right that the Google Calendar connection for Claude is meant for that kind of thing, not just my own agenda?**

Yes. The Google Calendar listing in the Claude marketplace names two uses that involve other people directly: scheduling new meetings by finding mutual availability, and coordinating schedules across multiple people.

The listing describes three further uses. One is understanding what's coming up on your calendar. Another is managing the calendar by creating or updating events. The last is preparing for meetings by reviewing attendee lists and details, which suits a week full of meetings with colleagues.